Noah asked one Claude Code session to tell his deployment session that a feature branch was ready. Minutes later, the deployment session still hasn't acted on it, and he can't tell whether the note was lost.

In Claude Code's cross-session messaging, sending does not guarantee arrival. When another session sends with the `SendMessage` tool, the receiving session checks the message against its own inbound controls. The check has three possible outcomes:

- **Delivered**: Claude Code passes the message to the receiving Claude.
- **Held**: Claude Code sets it aside, then delivers it when Noah approves it or when a later permission mode or settings change allows it.
- **Refused**: Claude Code drops it without delivering it.

So Noah should look at the deployment session. A held message can still get through with his approval, while a refused one has been dropped.